**`CLAUDE_CODE_TASK_LIST_ID` in Claude Code**

`CLAUDE_CODE_TASK_LIST_ID` is an environment variable that shares a task list across Claude Code sessions. Its value is an ID. When several Claude Code instances are given the same ID, they coordinate on one shared task list. The variable applies in sessions that have the Task tools. In this example for macOS, Linux, or WSL, the same two lines are run in each terminal that should take part, and `release-prep` is an ID picked for illustration:

```bash
export CLAUDE_CODE_TASK_LIST_ID="release-prep"
claude
```